**How to draft Table 1 and the participant listings with the clinical-trial-protocol skill**

These steps follow subsections 9.4.5 and 9.4.8 of the statistical plan produced by Step 4 of the clinical-trial-protocol skill in Anthropic's life-sciences repository.

1. Title the table "Baseline Characteristics by Treatment Arm". Its purpose is to demonstrate that the treatment groups are comparable at baseline.
2. Use the intent-to-treat (ITT) population, meaning all randomized participants analyzed by assigned treatment.
3. Set up three columns: Intervention Arm, Control Arm and Total.
4. Add rows for demographics, disease characteristics, prior treatments, baseline efficacy measures and baseline laboratory values.
5. Show continuous variables as mean ± SD (standard deviation) and median (range), and categorical variables as n (%).
6. Leave out p-values. The skill allows no statistical testing between arms at baseline and keeps the comparison descriptive, reasoning that randomization ensures balance and that hypothesis testing at baseline is inappropriate.
7. Place all individual participant data in appendices as listings. These cover demographics, adverse events (AEs), concomitant medications, laboratory data, efficacy endpoints and protocol deviations.
8. Besides the listing of all AEs, prepare separate listings for serious adverse events (SAEs), AEs leading to discontinuation, and deaths with narratives.
9. Sort every listing by treatment group first, subject ID second, and visit or date last.

The skill gives the listings three purposes: supporting the summary tables and analyses, being available for regulatory inspection, and making individual participant patterns identifiable.